A configuration file for a subtitle-polishing tool contains a list of Claude model names that someone typed in months ago. Each time the team wonders whether the list is current, a developer checks by hand and edits the file.

The Claude API can answer that question directly. Its Models API lists the available Claude models and their details, through one endpoint at `https://api.anthropic.com`:

```http
GET /v1/models
```

The subtitle tool can call it at startup or from a maintenance script, then compare the result with the names in its configuration, or drop the hand-kept list and build its choices from the response. The Models API is not among the beta APIs. Like the rest of the Claude API, it needs a Claude Console account and a way to authenticate.